Allowing more building and sharing in Claude Enterprise costs nothing, but restricting it later needs thought about existing content. Two settings act in opposite ways: switching off "Public projects" makes current public projects private, and moving Publishing to a stricter value removes nothing from the organization library. These are the cases to watch among the customization posture settings, most of which can be reversed freely and take effect from the moment they change.